Six tools appear on one Claude marketplace listing for US legal research. Three of the names begin with "analyze": `analyzeCaseDocument`, `analyzeCaseDocket` and `analyzeLaw`. Two begin with "search", namely `search` and `searchLaws`, and the remaining one is `getCaseDocument`. Together they make up the tool list of the Midpage Legal Research plugin, which is available to users who have a Midpage account.